# Portability checklist: taking `fallbacks` code for Claude Fable 5.2 somewhere new

On the Claude API, the beta request parameter `fallbacks` rescues a Claude Fable 5.2 (`claude-fable-5-2`) request that the model declines on policy grounds: the API runs the same request again on a fallback model, within the same call. The parameter does not work everywhere, so go through these checks before moving TypeScript code that depends on it.

1. **Is the destination the Batches API?** It rejects `fallbacks`. Remove the parameter from batched requests.

2. **Is the destination Amazon Bedrock, Vertex AI or Microsoft Foundry?** Server-side fallbacks are unavailable on all three. Register the client-side `betaRefusalFallbackMiddleware` on the TypeScript client in their place.

3. **Is the destination Claude Platform on AWS?** The docs do not list the parameter for it. Use `betaRefusalFallbackMiddleware` on the client there as well.

4. **Did the move drop the parameter without a replacement?** Fallbacks are opt-in. A request that lacks `fallbacks` simply stops when it is refused, so deleting the line changes what users see.

5. **Where the parameter stays, does the beta value fit its form?**

| Form | Accepted beta values |
|---|---|
| Array, such as `fallbacks: [{ model: "claude-opus-4-8" }]` | `server-side-fallback-2026-06-01` or `server-side-fallback-2026-07-01` |
| Scalar, `fallbacks: "default"` | `server-side-fallback-2026-07-01` |

Any other `server-side-fallback-*` value produces a 400 response. Because `server-side-fallback-2026-07-01` appears in both rows, code that sends it can use either form, while code that sends `server-side-fallback-2026-06-01` has to update the value before switching to the scalar form.